Continuing a conversation means sending certain web search results back to the Claude API in the next request, so the API never trims them. This covers searches that Claude called directly and searches made by a code execution call that paused before it completed. Both are returned in full regardless of the web search tool's `response_inclusion` parameter (`web_search_20260318` or later), even when its value is `"excluded"`, which otherwise removes result blocks consumed by completed code execution calls.